The AWS KMS key policy for Claude customer-managed encryption keys (CMEK) holds three Allow statements, each on `"Resource": "*"`. `AccountRootAdmin` gives the AWS account root `kms:*`. `AllowAnthropicCMEKCrypto` lets Anthropic's role encrypt and decrypt under an organization condition. `AllowAnthropicCMEKDescribe` lets that role call `kms:DescribeKey` unconditionally. Both placeholders must be replaced: the AWS account ID and the Anthropic organization ID.

```json
{
  "Version": "2012-10-17",
  "Statement": [
    {
      "Sid": "AccountRootAdmin",
      "Effect": "Allow",
      "Principal": {
        "AWS": "arn:aws:iam::<AWS_ACCOUNT_ID>:root"
      },
      "Action": "kms:*",
      "Resource": "*"
    },
    {
      "Sid": "AllowAnthropicCMEKCrypto",
      "Effect": "Allow",
      "Principal": {
        "AWS": "arn:aws:iam::915198916910:role/anthropic-cmek-client-us"
      },
      "Action": ["kms:Encrypt", "kms:Decrypt"],
      "Resource": "*",
      "Condition": {
        "StringEquals": {
          "kms:EncryptionContext:anthropic:org_uuid": ["<ORGANIZATION_UUID>"]
        }
      }
    },
    {
      "Sid": "AllowAnthropicCMEKDescribe",
      "Effect": "Allow",
      "Principal": {
        "AWS": "arn:aws:iam::915198916910:role/anthropic-cmek-client-us"
      },
      "Action": "kms:DescribeKey",
      "Resource": "*"
    }
  ]
}
```